Letting a whole company see, review and improve its AI agents was the reasoning behind the agents-as-code rule at ABC Legal, a U.S.-based legal document delivery company. The argument runs from what an agent is made of: "an agent is really just structured text, a prompt plus configuration," and text can be kept in a repository. That view belongs to ABC Legal's CTO, Brandon Fuller, who required every agent to be defined as code when the company first deployed Claude Managed Agents.